After an app receives the Sign in with Claude callback on the device and checks it, three jobs remain: trading the code for an ID token, validating the token, and creating or linking the user's account. One arrangement forwards four values to your back end (the code, the code verifier, `nonce`, and the redirect URI) and gets the session back in the response body, with no cookie; that is the confidential client's route in this beta service. The other arrangement keeps all three jobs inside the app, which is what a public client does.